**Bad tag key or too much grouping: which caused my 400?**

*I edited the group-by part of a Usage and Cost Analytics API request, and now it's rejected. Where do I look?*

Read the error message first. When a request breaks a limit on grouping by project or project tag, the `400` message states that limit, and you fix it by changing the request to fit.

Another cause tied to grouping is the tag key, the name by which a request refers to a tag. Grouping by a key that your organization hasn't created also returns `400`. Open the tags page in claude.ai, https://claude.ai/admin-settings/tags, and compare your key with the tag's name there.

Both cases concern reports by project and project tag, in beta under `analytics-usage-cost-2026-08-24`.